**Q: Blackbaud plugin for Claude: live answers through SKY API, correct?**

Correct, going by the plugin's listing in the Claude marketplace. It says: "Ask natural questions and get live answers, powered by Blackbaud's SKY API and MCP integration." Two pieces are credited there. One is SKY API, which is Blackbaud's programming interface. The other is the MCP integration, and the listing also names a Blackbaud MCP server that brings nonprofit data into Claude's AI workspace. On the user's side, the input is a question in ordinary language, such as one about a constituent, an event or a donation, and the listing describes the answers that come back as live.